**Q: Where does the Agent Battle bot learn which server to talk to and which world to generate? Our host just announced a different address halfway through the session.**

Both values come from a file. In Anthropic's Agent Battle Minecraft workshop, the event server URL and the world seed are stored in `.env.event` in the `agent-battle` directory, and the participant launcher `setup.sh` reads that file automatically.

When the host announces a new URL mid-session, you have two options. Pulling the repository picks up the change:

```bash
git pull
```

Alternatively, you can override the URL yourself by exporting an environment variable, filling in the address the host gave you:

```bash
export EVENT_URL=...
```